Pages that shift or reflow can move a button away from the pixel position where it appeared, and some controls are awkward to hit with a pointer at all. With the Claude API's browser use tool, Claude on `claude-sonnet-5-5` and other supported models picks its targeting style from what the page exposes, guided by your prompt and your application's tool results. When a usable accessibility tree exists, the better option is to identify the element itself with a target like `{"type": "ref", "ref": "ref_2"}`. That style uses element references, which `read_page` and `find` supply.